# Questions and answers about Anthropic's pdf skill

**What is it?** The pdf skill is a set of instructions for Claude on handling PDF files. Its main file is `skills/pdf/SKILL.md` in Anthropic's GitHub repository anthropics/skills.

**Which command-line tools does it cover?** There are four: qpdf, pdftk, and the poppler-utils programs pdftotext and pdfimages.

**Does it assume that pdftk is installed?** No. The skill marks pdftk "if available." Where the program is present, the skill gives one command each for merging, splitting and rotating, in that order:

```bash
pdftk file1.pdf file2.pdf cat output merged.pdf
pdftk input.pdf burst
pdftk input.pdf rotate 1east output rotated.pdf
```

**Is a watermark added with one of those shell tools?** The skill's watermark recipe uses the Python library pypdf instead. It takes the first page of a watermark file, merges it into each page of the document, collects the pages in a `PdfWriter`, and writes the result to a new file.

```python
from pypdf import PdfReader, PdfWriter

watermark = PdfReader("watermark.pdf").pages[0]
reader = PdfReader("document.pdf")
writer = PdfWriter()

for page in reader.pages:
    page.merge_page(watermark)
    writer.add_page(page)

with open("watermarked.pdf", "wb") as output:
    writer.write(output)
```

**Where are JavaScript libraries covered?** The skill sends Claude to a companion file, REFERENCE.md, for JavaScript libraries such as pdf-lib.

**What else is in REFERENCE.md?** According to the skill, that file is also the place for troubleshooting guides and for advanced usage of pypdfium2.